Priya is in her first year of a biology degree. Her classmates use AI tools for lab write-ups and exam prep, and she wonders whether there is a structured place to learn about using AI that is written for students like her.

Claude Academy offers a course called "AI Fluency for Students," which fits her situation. Its first lesson is titled "Welcome to AI Fluency for students." That lesson is an orientation built around a video, and it has two stated goals. By the end, a learner should understand the content that the course covers, and should be able to explain why AI Fluency is an essential skill for students.

Priya can start with that welcome lesson, see what the course includes and why the skill matters for someone in her position, and then move on to the later material.